# How to export Claude in Chrome conversations with the Compliance API

Claude in Chrome is a browser extension that lets users talk to Claude in a side panel. These steps apply to Claude Enterprise organizations, using a Compliance Access Key with the `read:compliance_user_data` scope.

**1. Plan for three kinds of conversation.** One organization can have more than one kind, so export all of them.

| Kind | How it ran | Where to fetch it |
| --- | --- | --- |
| Local session | On the user's machine, in the classic side panel or from a scheduled shortcut | Local session endpoints, `product_surface` of `claude_in_chrome` |
| Remote session | In the side panel, as a Cowork session in the cloud | Remote session endpoints, `product_surface` of `cowork_remote` |
| Chat | In the side panel, as a chat in the unified Claude experience | Chat endpoints |

The classic side panel is the panel version that runs conversations on the user's machine. A scheduled shortcut is a saved prompt that runs on a schedule.

**2. Fetch every `cowork_remote` session and every chat.** Neither object has a field showing that it came from the extension.

**3. Keep both sides of an apparent duplicate.** A chat can continue in a remote session, and either one can contain something the other lacks.

**4. Schedule the job to repeat.** Retention can remove a conversation before you export it. Once a user deletes a remote session or a chat, its message content is no longer returned.

**5. Know when local sessions are absent.** Claude in Chrome's local sessions are not captured while the organization has HIPAA readiness enabled, or while zero data retention (ZDR) is in effect for those sessions. A local session that was captured stays available after the user deletes the conversation or the scheduled shortcut that started it.